Automatic retries is the topic in the Claude Code error reference that covers a specific group of messages. Among them are `Connection lost before a response was produced`, `Connection closed while thinking`, `Response stalled while thinking` and `Connection lost while your computer was asleep`. It also covers a tool-call failure, shown as `The model's tool call could not be parsed (retry also failed).`